Oluwaseun, an endpoint engineer, is planning his company's move of Claude Desktop from Amazon Bedrock to Claude Enterprise. He wants to know whether the notes Claude has remembered about each user come along, and he can't find an admin switch or a consent screen for it.

He is looking for the word-for-word memory migration, and no such switch or screen exists on his side. Anthropic turns this part of the migration on separately for each organization, and the company's Anthropic account team can tell him whether it's on. It runs only on computers where the configuration key `importThirdPartyHistoryIntoOrgUUID` is deployed. Deploying that key is the organization's only approval, and Claude doesn't ask users first. Where memory migration is on, every computer should be updated to Claude Desktop 6.6395.0 or later.